**"Remote credentials fetch failed"**

This Claude Code error means a short-lived credential from the Anthropic API could not be obtained. Remote Control, which connects claude.ai/code or the Claude mobile app to a session on your machine, needs that credential to establish its connection. For the full error, start a session from your shell with a debug log:

```bash
claude --remote-control --debug-file claude-debug.log
```

Then search `claude-debug.log` for `code-session`.